Missing values, inconsistent formats and outliers can all turn up in a file of program metrics. Someone who uploads such an XLSX or CSV file for charting in the Claude app can expect these issues to be flagged, along with suggested fixes, at the start of the work. The order matters here: Claude points out the data problems and proposes corrections first, and the dashboards and charts come afterward.